**Q: I believe Sentry's project stats endpoint can show hourly counts of events that got rejected, not only the ones received. Correct?**

That is correct, according to the `sentry-api` skill reference in Anthropic's claude-tag-plugins repository. The endpoint `GET /api/0/projects/{org}/{project}/stats/` returns event counts over time for one project, with `{org}` and `{project}` being the organization and project slugs. Its `stat` parameter chooses what is counted and takes `received`, `rejected` or `blacklisted`. Its `resolution` parameter takes `10s`, `1h` or `1d`. The remaining two parameters are `since` and `until`.

Hourly counts of rejected events would be requested like this:

```
GET /api/0/projects/{org}/{project}/stats/?stat=rejected&resolution=1h
```